**Q: So I've flagged a break in a pull request to Anthropic's Terraform provider, and the author is going to ask me what to do instead. Am I expected to suggest something, and if so, what sort of thing?**

Yes, when a compatible alternative exists, REVIEW.md in anthropics/terraform-provider-anthropic wants it in the finding. The file names five: deprecate first, accept both spellings for a release, add a state upgrader, narrow the condition, or keep the old default. A state upgrader (`StateUpgrader`) is what migrates existing state when an attribute changes and the schema `Version` is bumped. The expectation also holds for breaks the author declared on purpose. A `!` in the title or a `BREAKING CHANGE:` note gets the same blocking finding, with the compatible alternative spelled out.